**Data inventory worksheet: filling in the "which key" column for Claude Enterprise**

Maren maintains her company's list of data stores. Her organization has set up a customer-managed encryption key (CMEK) on Claude Enterprise, and she completed these rows.

| Item | Key | Note |
| --- | --- | --- |
| Artifacts in conversations and the **Artifacts** tab | Ours | Claude Design, Slides, Docs, Data, Motion, Sheets, Whiteboards, and design systems (beta). |
| Data from the standalone Claude Design app at claude.ai/design | Might not be ours | The app is retired. |
| Chat content, with skills and plugins | Ours | Two connector exceptions follow. |
| Cached skill list per connector | Anthropic's | Frontmatter such as name and description, plus file paths, sizes and hashes. |
| Saved **Always allow** approvals | Anthropic's | Connector ID, skill name and version, stored per user. |
| Anything written before the key took effect | Anthropic's | CMEK isn't retroactive. |
| Search indexes from before key setup | Anthropic's | This lasts until the content is updated or deleted. |
| User account data | Anthropic's | Names, email addresses, profile pictures, device names. |
| Preserved records | Anthropic's | Anthropic can preserve specific records in three narrow cases. |

She added four footnotes. The two connector rows apply only after an owner turns on skills from connectors. Revoking the company's key would not lock the older search indexes. Terms typed into searches that carry them in the request URL might end up in logs outside the company's key. Finally, artifacts can be shared with colleagues inside the organization, but public sharing is unavailable under CMEK.